An agent that reads tickets through a private MCP server faces a routing problem in Claude Managed Agents (beta): the connection to MCP servers comes from Anthropic, so a worker running in your self-hosted sandbox is not the one that dials it. The same is true for a server in front of a company wiki. An MCP tunnel can provide the path, with either a self-hosted sandbox or a cloud environment. Request access first, since tunnels are in research preview, and expect them only on the Claude API.